**Q: How does my server find out that a Zoom RTMS stream has begun or ended, and is there anything I should watch for in the handler?**

Zoom signals both through webhook events. A stream starts with `meeting.rtms_started`, `webinar.rtms_started` or, for Video SDK, `session.rtms_started`. It ends with the matching `meeting.rtms_stopped`, `webinar.rtms_stopped` or `session.rtms_stopped`. The manual RTMS WebSocket example in the Zoom plugin for Claude (anthropics/knowledge-work-plugins) lists them in two arrays:

```javascript
const RTMS_EVENTS = ['meeting.rtms_started', 'webinar.rtms_started', 'session.rtms_started'];
const RTMS_STOP_EVENTS = ['meeting.rtms_stopped', 'webinar.rtms_stopped', 'session.rtms_stopped'];
```

As for the handler, the example marks one rule as critical: respond 200 immediately, before any processing. The first statement in its `/webhook` route follows this comment:

```javascript
// CRITICAL: Respond 200 IMMEDIATELY before any processing!
res.status(200).send();
```